**Our runbook says to kill an old credential first and then roll out its replacement. Does that order work for an MCP tunnel connect token in Claude Enterprise?**

No, reverse it. The connect token is the credential that the tunnel client in your tunnel stack reads at startup, and an install of the stack disconnects when its token is revoked. Revoking first would disconnect every install that hasn't switched yet.

Have an Owner (Owner or Primary Owner) create the new token and leave the old one active. Switch each install, whether it runs on Helm or Docker Compose, and ask for the revocation only when no install uses the old token. A leaked token is the exception: follow the procedure for responding to a leaked credential instead, even on a research preview tunnel.